**`timeout_seconds` and `max_wait_seconds`: the limit on a wait**

In async tools on the Claude Messages API, `timeout_seconds` is Claude's optional input on a `wait` call, and `max_wait_seconds` is an optional setting on the wait tool. Your application holds the call, leaving it unanswered, for at most the smaller of the two. With neither set, there's no limit, so consider one of your own. The limit covers one wait, and Claude can call `wait` again. To give up on a call that never finishes, end that call.

```json
{ "type": "wait_20261101", "name": "wait", "max_wait_seconds": 600 }
```